**Claude's first-week plan for our new hire looks polished. Can I just send it to the hiring manager?**

Read and evaluate it first. Anthropic's AI Fluency course calls this kind of evaluation discernment. It's easier if you ask Claude to cite its sources and state its assumptions. Then check in this order:

1. Open each cited file and confirm that the dates, names, and systems match.
2. Check that the plan uses the leave addendum for the hire's location.
3. Compare it with a plan you wrote for an earlier hire.
4. Ask the hiring manager about each item marked "to confirm."

When you find something wrong, tell Claude in the same chat and ask it to correct the plan.